**Q: I see `human_review` has a "disabled" option on `anthropic_beta_workspace`. So any admin can flip it in Terraform with nothing else needed?**

A: No. In the Anthropic Terraform provider, `inference_data_privacy.human_review` sets whether Anthropic's human review applies to the Workspace, through a `type` of "disabled" or "enabled", and `disabled` needs Anthropic's approval. Anthropic must also have enabled your organization for human review control before you set `human_review`, or the apply fails with a 400.

```terraform
betas = ["efs-2026-10-01"]
inference_data_privacy = {
  human_review = { type = "enabled" }
}
```

If you leave the argument out, a new workspace gets `enabled`, and an existing workspace keeps the value it has. An Admin API key can't set it, so use an OAuth token or a user's or service account's API key.